`www.` receives no special handling in the domain lists of the Claude Managed Agents tools `web_search` and `web_fetch`. It counts as an ordinary subdomain. Since an entry in `allowed_domains` or `blocked_domains` matches itself and its subdomains, the bare `example.com` covers `www.example.com` as well. Coverage does not extend upward or sideways: `docs.example.com` matches neither `example.com` nor `api.example.com`.

```json
{ "type": "web_fetch", "name": "web_fetch", "enabled": true, "blocked_domains": ["example.com"] }
```